An Enterprise organization that wants inactive Claude Tag sessions removed automatically chooses a length of time, and sessions that remain inactive past it can then be deleted, with no way to restore them. The control for this is under Organization settings > Data and privacy, and its name is "Retention period for Claude Tag sessions". Anthropic described it in a changelog entry dated December 4, 2026.